Priya leads a small team that maintains in-app video meetings for a fitness coaching product, and she wants every bug report to arrive with the same details so nobody has to chase them afterward.

The Meeting SDK triage intake in the Zoom plugin, a partner-built Claude plugin in the anthropics/knowledge-work-plugins repository, supplies a ready order of questions for Zoom Meeting SDK problems. It has six steps:

1. Which SDK and which platform.
2. On the web, Client View or Component View.
3. Join or start, and the role.
4. The exact inputs, copied and pasted with secrets redacted.
5. The symptom, placed in one bucket.
6. A minimal reproduction plus logs.

Priya can turn those six steps into the fields of her team's report form. The intake presents them as what to ask first when someone says the Meeting SDK isn't working.